A finished clone or download does not guarantee that Claude Code can add a plugin marketplace, the catalog it installs plugins from. Claude Code still needs a `marketplace.json`, whose default spot is `.claude-plugin/marketplace.json` under the root of the repository. If the marketplace is yours, put the file in that spot and add the marketplace again. If it belongs to someone else, request the precise source the owner publishes. The missing file produces `Marketplace file not found at <path>/.claude-plugin/marketplace.json`, which the add command prefixes with `Failed to add marketplace:`.